A suspected leak calls for stopping the Claude Developer API key, and the choice is between a permanent stop and a reversible one. The permanent option is **Delete**. The reversible option is **Disable**, undone later with **Re-enable**. Don't count on that reversal if your organization has switched off **Allow creating new API keys**, because re-enabling isn't possible during that time. Both options are on the Claude Console's API keys page at `platform.claude.com/keys/api-keys`.